`mid-conversation-tool-changes-2026-07-01` has the wider platform reach of the two beta headers that enable Claude's mid-conversation tool changes, the feature for offering or withdrawing tools between turns. It is supported on the Claude API, Amazon Bedrock, Claude Platform on AWS, Claude Models on Google Cloud (Anthropic managed), Claude Models on Google Cloud (Google managed) and Microsoft Foundry. The other header, `inline-tools-2026-09-15`, omits Amazon Bedrock and the Google managed offering, and is preferred wherever both are accepted.